**We call `Converse` in one service and `bedrock-mantle` in another. How does each reach Claude Opus 5.6 on Amazon Bedrock?**

The `Converse` service is straightforward. `Converse` and `InvokeModel` are the APIs of the `bedrock-runtime` endpoint, where the model ID is:

```text
global.anthropic.claude-opus-5-6
```

For the other service, look at the list of models that `bedrock-mantle` supports. When Claude Opus 5.6 isn't on it, call `bedrock-runtime` instead. Before changing endpoints, verify support for each feature the service relies on, such as token counting.

The `global` prefix lets AWS route requests worldwide. Keeping them in one geography takes that geography's prefix, which Claude Opus 5.6 might not accept.